"Should I open everything up now, in case we need it later?" asks a junior developer at a board game publisher, who is defining where a rules-proofreading agent will run.

For Claude Managed Agents, the Anthropic Terraform provider (beta) describes that place with an `anthropic_beta_environment` resource, and the starting point is limited networking with nothing added:

```hcl
resource "anthropic_beta_environment" "proofing" {
  name   = "rules-proofing"
  config = { cloud = { networking = { limited = {} } } }
}
```

Three settings can be added to that configuration: `allowed_hosts`, `allow_package_managers` and `allow_mcp_servers`. Each belongs there only if the job needs it. Proofreading rulebook text needs none of them, so the block stays as shown. If the agent's work later depends on a particular host, a package manager or an MCP server, the developer adds the matching setting then, taking its exact form from the resource's Terraform Registry page.